**Q: Is this a bug? The `thinking` blocks I get from Claude Sonnet 5.6 have a signature but no words.**

It's the default behavior. Unless you ask otherwise, a `thinking` block in a Claude Sonnet 5.6 Messages API response holds a signature and has no text. Two things are hidden as a result: the model's reasoning, and the progress updates that it writes between tool calls.

To see text, set `display` in the request's thinking configuration. The value `"summarized"` returns summaries of the reasoning together with the progress updates. The value `"updates"` returns just a summary of each progress update and needs the `thinking-display-updates-2026-08-18` beta header. In tool-use loops, send the blocks back unchanged even when they're empty.